# Readiness date in the MCP SEP review queue

The readiness date is recorded on each entry in the Model Context Protocol (MCP) SEP review queue, and the oldest date comes first among otherwise equally ranked proposals. A proposal deferred only because a Core Maintainer meeting agenda was full keeps its readiness date. A proposal that was returned for substantive revision receives a new readiness date when it is resubmitted.